The migration steps for Claude Sonnet 5.6 are meant for code that calls the Messages API. Claude Managed Agents is handled separately, with its own steps for moving an agent to a new model. The steps vary by starting model, and those for Claude Sonnet 4 (`claude-sonnet-4-20250514`) also cover earlier Sonnet models such as Claude Sonnet 3.7.